Expose an API is the Entra step used when the Claude Office add-in authenticates to a gateway or bootstrap endpoint, meaning the manifest sets `entra_scope` or `gateway_auth_source=entra`. The admin sets the Application ID URI to `api://<app-guid>` and adds a scope, for example `access_as_user`, with admin consent enabled. Next, under API permissions → My APIs, that scope is added as a delegated permission. In a single-app topology, where one app is both client and resource, the app grants the permission to itself. The claude-for-msft-365-install plugin documents these steps.